After an admin saves a Stripe key in Claude Tag's connect form, the key has to be applied to Claude's calls to Stripe's HTTP API at `api.stripe.com`. That injection does not happen inside the sandbox. It takes place outside of it, at the network boundary, and the part of the system responsible is called the Agent Proxy.